Someone who already holds a JSON file of claims and wants survival scores attached to them does not need `/vouch-run`, which executes a whole vouch pipeline. A standalone option puts the list of Claims through the vouch adversary and writes out verified verdicts. In the Vouch plugin, available in the Claude marketplace, that option is `vouch-verify`.